**Comparison: the two halves of Jamf's Claude architecture**

Jamf, the Apple device management and security company, uses Claude in two ways and split them by design, as Anthropic's case study describes. One half is Claude Enterprise. The other is Claude on Amazon Bedrock, a platform for building generative AI applications and agents at production scale.

| | Claude Enterprise | Claude on Amazon Bedrock |
|---|---|---|
| Role | Broad employee knowledge work | API layer for embedded automation |
| Access | A governed interface any employee could use on day one | Developer-controlled API access |
| Typical work | Knowledge work done by employees | Embedded workflows that don't need a human at every step |
| Commercial fit | Procured via AWS Marketplace for accelerated procurement cycles and consolidated billing | Usage-based pricing, suited to engineering-driven workloads where per-seat licenses don't make economic sense |

An API was not Jamf's choice for the general workforce. After evaluating several platforms on model quality, data privacy, administrative controls, cost and ease of adoption, Jamf concluded that building on an API would have required engineering resources and served mostly technical users. Claude Enterprise could be deployed immediately, with controls that met Jamf's SOC 2 and ISO-27001 posture.

On the programmatic side, Senior Director of Information Technology Melissa Dunham explained the choice this way: "Bedrock fits naturally into our infrastructure and procurement frameworks: No new vendor relationships, no new procurement overhead, and it maps cleanly to our existing cloud security and compliance controls like SOC 2 and ISO-27001."